**Settings > Design systems** is the page in Claude Desktop on third-party (3P) where users manage design systems, the brand and style templates that Claude follows in Design and Slides. Claude Desktop hides this page while an administrator has `artifactsDesignSystemsEnabled` set to `false`, a key that requires version 19.9903.0 or later. With the page hidden, users can't add, update or remove a design system, and they can't change which one is their default.